Adaeze has inherited a recipe-archive search at a food publisher and has been asked to have Claude sort the results better. She doesn't know where in the pipeline the model call belongs. The archive already uses hybrid search, which combines a vector index and a BM25 index.

LLM-based re-ranking, covered in the Claude Academy course "Claude with Amazon Bedrock", places the call at the end of a five-step flow:

1. Run the hybrid search (vector + BM25) as usual.
2. Merge the results as before.
3. Pass the merged results to a re-ranker function.
4. The re-ranker sends everything to Claude with a specific prompt.
5. Claude returns a reordered list of the most relevant documents.

Adaeze's first two steps already exist, so her work is writing the re-ranker function and its prompt. The call to Claude adds latency to every search.